**How do I know which `--algorithm` value to pass to mcp-publisher?**

*First time publishing a server under my own domain here. The login command has an algorithm option and I have no idea what decides it. Is it just preference?*

Your published proof record decides it. For DNS or HTTP authentication with the official MCP Registry (still in preview), you publish a line shaped like `v=MCPv1; k=...; p=...`, where `k=` names the algorithm and `p=` holds the public key. The `--algorithm` flag of `mcp-publisher` must name the same algorithm as `k=`, and it is `ed25519` when omitted.

With DNS authentication, look at the record like this:

```bash
dig TXT example.com +short
```

With HTTP authentication, read the file at `/.well-known/mcp-registry-auth`. Each login also prints an `Expected proof record:` line to compare against what is published.